People whose everyday browser isn't Chrome can still have Claude open sites, read pages, click, type and fill forms in Claude Cowork. They don't need the Claude in Chrome extension, which runs in the user's own Chrome browser, and they lose no browsing capability by going without it. Claude Desktop includes a browser that matches the extension's capabilities and works independently of whatever browser the person prefers. This is the Cowork built-in browser, in gradual rollout to Pro, Max, Team and owner-enabled Enterprise plans.